Short on disk space, Omar is tempted to delete everything in his home folder with "claude" in the name and start fresh.

Claude Code lets him delete its application-data paths under `~/.claude/` by hand, such as `projects/` or `history.jsonl`, as long as he accepts what each one costs. A blanket delete would go too far, though. Three paths should not be deleted: `~/.claude.json`, `~/.claude/settings.json`, and `~/.claude/plugins/`. They hold his account details, preferences, and installed plugins.

He should also spare the state files to keep under `~/.claude/`:

- `.credentials.json`, his login credentials
- `agent-memory/`, which holds subagent memory
- `jobs/` and `daemon/`, which hold background session state

If his aim is to drop one project's data, `claude purge` with that project's path does it and shows a plan first.